Priya runs desktop support for a logistics company with four hundred Windows laptops. Her technicians have been walking from desk to desk, clicking through the Claude installer on each machine, and nobody knows which version anyone has.

Her company is on a Claude Enterprise plan, so she can stop the desk visits. Administrators on Team or Enterprise plans can deploy Claude Desktop for Windows automatically across the organization and manage installations and updates centrally. Anthropic offers MSIX packages, a Windows app package format, for deployment through Microsoft Intune, SCCM, Group Policy, or PowerShell.

Priya picks whichever of those methods matches the infrastructure her company already has. Since she wants the install to run with no clicks from employees, she uses the MSIX package directly with her enterprise management tool, which is the route for silent deployment without user interaction.